**A cancel tool is only usable with something to pass it**

An application on the Claude Messages API defines a custom tool that stops background work and takes an identifier as input. For Claude to call it, that identifier has to be in the conversation. A reply that says only "still running" doesn't provide it. The place to supply it is the answer to the slow call itself: with async tools, the `tool_result` that has `status: "running"` should name the job ID in its `content`.